**We're on Enterprise with a Claude Tag admin. Does the Owner still have to do anything?**

Yes. A Claude Tag admin can administer most of Claude Tag (Claude in your Slack channels), but these controls stay Owner-only even on Enterprise:

- The switch at the top of the Claude Tag page that turns Claude Tag on or off for the whole organization
- `Allow direct messages`
- `Who can tag Claude`
- Pairing or disconnecting workspaces
- Channel name rules and the bundles on them
- `Channels Claude can search`
- Setting guests to `Full access` or `Inherit`

The first item is separate from the switches for every channel, a workspace, or a channel, which a Claude Tag admin can use. For guests, that admin can choose `Restrict` or `Channel only`.